**Where a session must run to publish a page to claude.ai**

A `claude remote-control` session publishes pages only if you were the one who started it and Claude Code is at v2.1.281 or newer. A Claude Tag session does so only when the organization has enabled Claude Tag as well as artifacts. The Claude desktop app needs to be at version 1.13576.0 or above. Cloud sessions, the VS Code extension, and the CLI also qualify. Together these form the surface requirement for Claude Code artifacts, the interactive pages Claude Code publishes from a session.